**Finding the workspaces attached to a telemetry destination**

*Q: Given one telemetry destination, which call in the Anthropic TypeScript SDK tells me what workspaces it has?*

A: Use `list` on the `workspaces` sub-resource of telemetry destinations. The full beta method is `client.beta.organization.telemetryDestinations.workspaces.list`, and its first argument is the destination ID:

```ts
const workspaces = await client.beta.organization.telemetryDestinations.workspaces.list(
  destinationID,
  { ...params },
);
```

It performs GET /v1/organizations/telemetry_destinations/{destination_id}/workspaces and returns a `BetaTelemetryDestinationWorkspacesPageCursor`. Don't confuse it with `telemetryDestinations.list({ ...params })`, which lists the destinations themselves and takes no ID.